Learning Output Style, a plugin for Claude Code, activates automatically at session start once it has been installed. It requires no slash commands and no special invocations. The user works on coding tasks as usual, and with the plugin active Claude pauses at strategic points to request the user's input.